Finding out from Terraform where an Anthropic Workspace's retained inference data and transcript copies are sent, and whether Anthropic's human review covers the Workspace, takes one preparatory step: the value `efs-2026-10-01` has to appear in `betas`.

```hcl
data "anthropic_beta_workspace" "example" {
  workspace_id = "<ID of the Workspace>"
  betas        = ["efs-2026-10-01"]
}
```

Without that value, Terraform does not read the attribute holding this information, which the Anthropic Terraform provider's `anthropic_beta_workspace` data source calls `inference_data_privacy`.